The review-issue command in anthropics/claude-cookbooks tells Claude how to draft replies to bug reports. Every reply acknowledges the report and thanks the reporter, and Claude verifies the issue if possible by checking the referenced file or code. What follows depends on the finding. A valid, simple bug gets an invitation to submit a pull request (PR) with signed commits. A valid, complex bug is acknowledged, with a note that it's on the radar. A bug that is already fixed gets a reference to the fixing PR or commit.